# Code review: gating storage setup on Enterprise Frontier Safeguards status

A platform offers Enterprise Frontier Safeguards (EFS) to its customers on Claude Platform. This Python helper decides whether to show a customer the bucket option. Its argument is the parsed JSON of a user profile from `GET /v1/user_profiles/{id}`.

```python
def can_use_bucket(profile):
    return profile["programs"]["efs"]["status"] == "active"
```

**Comment 1: the overall status isn't enough.** `programs.efs.status` (`Programs.Efs.Status` in the C# and Go SDKs) is `pending`, `active`, or `rejected`. What the approval covers is reported separately under `features`, where each entry is `active` or `inactive`. An entry can go `inactive` while the overall status still reads `active`.

**Comment 2: pick the matching feature.** There are four, and each lets the customer's traffic use something different:

- `data_retention_exemption`: models that normally require data retention
- `cmek`: an encryption key held by the platform or the customer
- `storage`: a bucket held by the platform or the customer
- `human_review_exemption`: a workspace with Anthropic Human Review turned off

The bucket option depends on `storage`:

```python
def can_use_bucket(profile):
    efs = profile["programs"]["efs"]
    return (
        efs["status"] == "active"
        and efs["features"]["storage"]["status"] == "active"
    )
```

**Comment 3: allow for a short delay.** Right after Anthropic approves a customer the platform marked, this function may briefly return `False`. All four features usually activate within seconds, though a few minutes is possible, so callers should retrieve the profile again before reporting a problem.